A computer science sophomore, Wei, keeps a file of prompt tricks collected from forums. Each time a new AI tool appears, he wonders how much of the file still applies and whether studying AI skills now is worth it when he graduates in two years.

The AI Fluency Framework, taught in Claude Academy's AI Fluency for Students course, offers him something more durable. Its four competencies remain relevant regardless of how AI technology evolves. They are Delegation (problem awareness, platform awareness and task delegation), Description (the product, process and performance aspects of communication), Discernment (critical evaluation at those three levels) and Diligence (responsible, transparent and accountable AI use). Wei can put his study time into these four Ds and carry them with him as the technology changes.